**Q: Why does the content-strategy skill in Anthropic's Small Business plugin care so much about stock levels? Surely selling out is a good thing?**

The skill's view is that selling out too fast backfires. It instructs Claude to cross-check stock before any product goes on the push list, the part of the sales brief naming what to promote. Its illustrative case is a product with eleven units left: recommending a push on it "creates a campaign that sells out in two days and disappoints everyone it reached." The skill says this inventory check "matters more than it looks," and it pulls inventory on hand from Shopify so that a product about to stock out is never pushed.